# Code review: two untitled enum schemas for MCP elicitation

This review compares two draft schemas with the untitled definitions in the meta-schema proposed by Model Context Protocol (MCP) SEP-1330, created 2025-08-11. "Untitled" means that the enum values have no separate display names. SEP-1330 is Final and kept as a historical record, so confirm any rule against the current MCP specification.

**Draft 1: pick one color**

```json
{ "type": "string", "title": "Color Selection", "enum": [] }
```

`UntitledSingleSelectEnumSchema` requires `type`, which must be the constant `"string"`, and `enum`, an array of strings with at least one item. The empty array fails that minimum. Change it to `["Red", "Green", "Blue"]`. The `title` may stay, because `title` and `description` are optional strings. Add no other keys, since the definition sets `additionalProperties: false`.

**Draft 2: pick several colors**

```json
{
  "type": "array",
  "minItems": -1,
  "items": { "enum": ["Red", "Green", "Blue"] }
}
```

`UntitledMultiSelectEnumSchema` requires `type` as the constant `"array"` plus an `items` object, and both are present. Two problems remain. First, `minItems` and `maxItems` are optional numbers with a minimum of 0, so `-1` is out of range. Second, the `items` object has required keys of its own: `type` as the constant `"string"` and a non-empty `enum` array of strings. This draft omits the inner `type`.

Corrected version:

```json
{
  "type": "array",
  "minItems": 1,
  "maxItems": 3,
  "items": { "type": "string", "enum": ["Red", "Green", "Blue"] }
}
```

Optional `title` and `description` belong on the outer object. Both the outer object and `items` reject additional properties.